Three product brochures sent to Claude form a group with three members, and the prompt's markup can mirror that shape. An outer `<documents>` tag holds the group, while `<document index="1">`, `<document index="2">` and `<document index="3">` hold the members. The next prompt that handles brochures should reuse these descriptive names instead of coining new ones. Those two habits, nesting hierarchical content and keeping tag names consistent, are the XML best practices for current Claude models (Claude 4.6 and later models and Claude Haiku 4.5 included).